**Six mistaken beliefs about Claude Haiku 4.5, corrected**

1. *"It shuts off on October 15, 2026."* That date is a lower bound. Claude Haiku 4.5 will not be retired before it.

2. *"AWS has one model ID for it."* There are three. Claude Platform on AWS uses `claude-haiku-4-5`, Amazon Bedrock uses `anthropic.claude-haiku-4-5`, and Amazon Bedrock (bedrock-runtime) uses `global.anthropic.claude-haiku-4-5-20251001-v1:0`.

3. *"Setting effort controls how much it reasons."* Claude Haiku 4.5 has no support for the effort parameter and does not use adaptive thinking. It offers manual extended thinking, switched on with `thinking.type: "enabled"` and sized with `budget_tokens`.

4. *"The 300k batch output beta covers every Haiku model."* The `output-300k-2026-03-24` beta header raises output to as much as 300k tokens on the Message Batches API for a named list: Claude Opus 5.5, Opus 5, Opus 4.8, Opus 4.7, Opus 4.6, Sonnet 5.5, Sonnet 5, Sonnet 4.6 and Haiku 5.5. Claude Haiku 4.5 is absent from it.

5. *"Its cache read ratio applies to all Claude models."* A prompt caching read on Claude Haiku 4.5 costs 10% of base input, the usual share, but there are exceptions. Claude Fable 5.2, Mythos 5.2, Fable 5.1 and Mythos 5.1 charge 2.5%. Claude Opus 5.6, Opus 5.5, Sonnet 5.6 and Sonnet 5.5 charge 5%.

6. *"A million tokens always holds the same amount of text."* Models earlier than Claude Opus 4.7 fit about 750k words into 1M tokens. The current tokenizer, which arrived with Claude Opus 4.7, fits roughly 555k words, or 2.5M Unicode characters.